Version 1.16.0 of the Anthropic Python SDK (anthropic-sdk-python), released on 2026-10-20, changed how the client treats server-sent events with unrecognized event names: it began yielding them. As of that release, an event whose name the client does not know is passed along to the code consuming the events.